# How to download a file on Claude Platform on AWS and on Google Cloud

Download File, from the beta Files API, has example requests for the Claude API, Microsoft Foundry, Claude Platform on AWS and Google Cloud (Anthropic managed). Every one ends its URL in `/v1/files/{file_id}/content` and sends `anthropic-version: 2026-10-21`, while the base URL and authentication vary. The steps below cover AWS and Google Cloud, the two whose requests name a workspace.

## Claude Platform on AWS

1. Set `FILE_ID`, `AWS_REGION`, `AWS_ACCESS_KEY_ID`, `AWS_SECRET_ACCESS_KEY`, `AWS_SESSION_TOKEN` and `ANTHROPIC_AWS_WORKSPACE_ID`.
2. Have curl sign the request with AWS SigV4 through `--aws-sigv4` and `--user`.
3. Send the session token and the workspace ID as headers.

```bash
curl https://aws-external-anthropic.$AWS_REGION.api.aws/v1/files/$FILE_ID/content \
    -H 'anthropic-version: 2026-10-21' \
    --aws-sigv4 "aws:amz:$AWS_REGION:aws-external-anthropic" \
    --user "$AWS_ACCESS_KEY_ID:$AWS_SECRET_ACCESS_KEY" \
    -H "x-amz-security-token: $AWS_SESSION_TOKEN" \
    -H "anthropic-workspace-id: $ANTHROPIC_AWS_WORKSPACE_ID"
```

## Google Cloud (Anthropic managed)

1. Set `FILE_ID`, `ANTHROPIC_GOOGLE_CLOUD_PROJECT` and `ANTHROPIC_GOOGLE_CLOUD_WORKSPACE_ID`.
2. Write the project and workspace into the path on `claude.googleapis.com`, with `locations/global` between them and `/invoke` after the workspace.
3. Use the output of `gcloud auth application-default print-access-token` as the bearer token.

```bash
curl https://claude.googleapis.com/v1/projects/$ANTHROPIC_GOOGLE_CLOUD_PROJECT/locations/global/workspaces/$ANTHROPIC_GOOGLE_CLOUD_WORKSPACE_ID/invoke/v1/files/$FILE_ID/content \
    -H 'anthropic-version: 2026-10-21' \
    -H "Authorization: Bearer $(gcloud auth application-default print-access-token)"
```

## Where the workspace ID goes

The AWS request puts the workspace ID in the `anthropic-workspace-id` header. The Google Cloud request puts it in the URL after `workspaces/` and sends no such header. Note too that `/v1/` occurs twice in the Google Cloud URL, once before `projects` and once before `files`.